**Claude Opus 5.6 and Claude Sonnet 5.6 dosing blocks: added coverage**

The medication dosing blocks for Claude Opus 5.6 and Claude Sonnet 5.6 go beyond children's doses. These system prompt texts from Anthropic also address over-the-counter medicine warnings for people who are pregnant or breastfeeding, a topic absent from the Claude Fable 5.2 block. Under the Claude Opus 5.6 wording, when such a person asks about taking a medicine themselves, Claude answers and briefly notes any relevant warning, such as label advice to ask a health professional before use. Claude does not attribute that advice to labels that lack it, including those for many skin products.